An IT administrator named Tomasz has been asked to build a script that pulls his university's spending on Claude in Slack. He wants to know what credential the script needs and whether he can make it himself.

The script will call the Analytics API, which reports an organization's spend, including Claude Tag (Claude's usage in Slack). Two conditions apply. The organization must be on a Claude Enterprise plan, and the calls need an API key that carries the `read:analytics` scope. Nobody except the organization's primary owner can create that key, so unless Tomasz holds that role, he has to ask the person who does. The primary owner creates it at `claude.ai/admin-settings/api-access`. Tomasz's script then sends the key in the `x-api-key` header of each request.